**Keeping the same desktop behavior with a shorter tool definition**

To preserve what a 1024x768 computer use setup did on the Claude API after an upgrade, begin by stripping the tool definition. Remove `enable_zoom` if it is there, then `display_number`, `display_height_px`, `display_width_px` and `name`, since any of the five is rejected by the new version. An old definition such as this one, used with its beta header, left zoom off:

```json
{"type": "computer_20251124", "name": "computer", "display_width_px": 1024, "display_height_px": 768, "display_number": 1}
```

Matching it takes a new `type` plus an explicit zoom setting, which yields the `computer_toolset_20260801` entry:

```json
{"type": "computer_toolset_20260801", "configs": {"zoom": {"enabled": false}}}
```